Fraud / intentional misrepresentation has five baseline elements in the claim-chart skill of Anthropic's claude-for-legal repository, based on Restatement (Second) of Torts § 525 and CACI 1900. They are misrepresentation of material fact (or actionable omission), knowledge of falsity (scienter), intent to induce reliance, justifiable (or reasonable) reliance, and damages proximately caused by the reliance. The template notes that fraud must be pleaded with particularity under Fed. R. Civ. P. 9(b) and most state equivalents. It adds that some jurisdictions distinguish affirmative misrepresentation from omission, which is actionable only with a duty to disclose.